**One Claude API response asked for the weather in both Paris and San Francisco. I planned to send Paris back in one message, let Claude respond, then send San Francisco. Fine?**

Change that plan. Claude can request multiple tools in a single response, each as a `tool_use` block, and your application should handle every one of those calls before the conversation continues. Run the Paris lookup and the San Francisco lookup, then put both results into a single `user` message and send that. If one lookup fails, its result carries `"is_error": true` and an informative error message. Async tools add one variation: a slow call's entry in that message is a running result, and its outcome follows in a later message.